**When use-case-triage says no, does it always suggest some workaround I can take back to the business?**

Not always. For a NOT APPROVED result, the use-case-triage skill in the ai-governance-legal plugin (anthropics/claude-for-legal) states the reason: the specific red line, policy prohibition or registry entry that blocks the AI use case. Describing a version that could work is optional. The skill's sample wording is "A narrower version that keeps a human in the loop for every adverse decision might clear the elevated tier." Claude is to include such an alternative only if it is genuinely true, and the instruction adds: "Don't offer a workaround for every no."